**Body parameters of Create Deployment**

The request body of `POST /v1/deployments`, in the Claude API's beta Managed Agents, has four required parameters: `agent`, `environment_id`, `initial_events` and `name`. The `name` is a human-readable label for the deployment, between 1 and 256 characters long. The parameters `async_tools` and `budget` are optional. A minimal body with placeholder IDs looks like this:

```json
{
  "agent": "AGENT_ID",
  "environment_id": "ENVIRONMENT_ID",
  "name": "Weekly report",
  "initial_events": [
    {
      "type": "user.message",
      "content": [{"type": "text", "text": "Write the weekly report."}]
    }
  ]
}
```